**Reusing a web Inspector sign-in from the command line**

Someone who has signed in to an MCP server through the web version of the MCP Inspector may want a command-line run on that machine to pick up the resulting token instead of starting another browser sign-in. The Inspector CLI can do so. It finds the token by URL, so the server has to be given with `--server-url`, and it refreshes the token first if a refresh token was stored. Only tokens obtained on that same machine are covered. Pass `--use-stored-auth` to `mcp-inspector --cli` to get this behavior.